"I thought nothing sticks around on the provider's side," a type designer told the programmer at her small font foundry. Their agent runs shell commands to batch-check glyph files, and she had half remembered a phrase from a conference hallway.

The phrase was zero data retention, or ZDR, and it does not describe their setup by default. The agent is built on Claude Managed Agents (beta) and uses its agent toolset, the built-in tools such as `bash`, `read` and `glob`. Claude Managed Agents and that toolset are not eligible for ZDR. A session is a stateful resource, and its transcript persists until the developer deletes it.

Exactly one exception exists: self-hosted Managed Agents under Legacy ZDR. Both parts belong to the exception, so it concerns a self-hosted deployment that is also under Legacy ZDR. Any other arrangement, the foundry's included, falls under "Not eligible".